**Q: We cover a company that never posts slides. I figured that blocks the earnings-analysis skill in Anthropic's financial-services repo, since the deck is required. Am I wrong?**

The deck isn't required. The skill's workflow classes the investor presentation as supplemental material, gathered only if available. It describes the presentation as a PDF of the slides management presented during the earnings call, often posted on the investor relations site alongside the press release and usually titled "Q[X] [Year] Earnings Presentation" or "Investor Presentation". The other supplemental item is a data file: some companies provide Excel files with detailed metrics, under names such as "Supplemental Financial Information" or "Investor Data Sheet". The required documents are the press release, the 10-Q or 10-K, and the call transcript.